A DevOps team set its agent's tools to require sign-off. Large migration jobs began to stall, because the client handled only the team's own custom functions. One engineer proposes a branch that approves whatever shows up.

In Claude Managed Agents (beta), built-in tool calls arrive as `agent.tool_use` events and MCP tool calls as `agent.mcp_tool_use` events. If those tools ask for confirmation, the client needs a branch that answers each such event whose `evaluated_permission` is `ask`. This matters in workflow runs, the background executions of programs that run many agents, where tools of an agent that the workflow defines keep their permission policies.

The proposed shortcut defeats the sign-off: a branch that allows every call makes `always_ask` behave like `always_allow`. The team's branch should make a real decision for each call, for example by showing it to the engineer on duty, and deny the ones that shouldn't proceed.